**Q: In one turn Claude called my `run_bash` tool and also the advisor, yet no advice came back. Which happens first, my tool or the advisor?**

Your tool. With the advisor tool on the Claude Messages API (type `advisor_20260301`, beta), the executor model can leave an advisor call pending while it also emits a client `tool_use` block, such as one for your custom `run_bash` tool. That response ends with `stop_reason: "tool_use"`, not `"pause_turn"`.

Run the command and send back the `tool_result` blocks. The pending advisor call then runs at the start of that next request. You see `"pause_turn"` for a dangling advisor call only when no client `tool_use` block in the same turn is awaiting your result.